Five developers work on Sofia's API package, and each has configured Claude differently. One can edit the shared library, another cannot, and a third watches Claude read compiled bundles.

Committing a per-area Claude Code settings file gives everyone the same setup. Sofia adds `packages/api/.claude/settings.json`:

```json
{
  "worktree": {
    "sparsePaths": [".claude", "packages/api", "packages/shared"],
    "symlinkDirectories": ["node_modules"]
  },
  "permissions": {
    "additionalDirectories": ["../shared"],
    "deny": ["Read(./**/dist/**/*)", "Read(./**/build/**/*)"]
  }
}
```

`sparsePaths` limits which directories are checked out when Claude creates a worktree. `additionalDirectories` lets Claude read and edit `packages/shared/` when the session starts directly from `packages/api/`. The `Read` deny rules skip build output under `dist/` and `build/`.

One exception applies: this file does not load inside a worktree created from the session, so the deny rules need a second copy in the repository root's `.claude/settings.json`.